Customer-managed encryption keys (CMEK) on Claude Platform on AWS use an AWS KMS key that you create and then attach to a workspace. Two placement rules apply to that key. It belongs in the AWS account that hosts your Claude organization, and it has to be in the same region as the workspace it will protect. In the AWS KMS console, switch to that region before clicking **Create key**. With the AWS CLI, pass the region to `aws kms create-key` through `--region`.